# How to request cloud permissions for Claude usage and cost reporting

Teams that run Claude through Claude Platform on AWS or Claude Models on Google Cloud (Anthropic managed) can call both endpoints of the beta Usage and Cost Analytics API: `/usage` for token and request counts and `/cost` for USD amounts. On neither platform does an Admin API key authenticate the call, so the access request goes to whoever manages cloud IAM.

**On Claude Platform on AWS**

1. Ask for the AWS IAM actions `ListAccountUsage` and `ListAccountCost`, through which AWS authorizes these requests.
2. Point the reporting job at the Claude Platform on AWS base URL and use that platform's authentication.
3. List the AWS regions that hold your workspaces. A request sees only the workspaces in the region of the endpoint it was sent to, so an organization-wide figure takes one call per regional endpoint.
4. Drop report columns that cannot be populated. Every row returns `null` for `user_profile_id`, `claude_tag_category` and `claude_tag_user_id`, and for the four Claude Managed Agents dimensions: `agent_id`, `environment_id`, `deployment_id` and `session_id`.

**On Claude Models on Google Cloud (Anthropic managed)**

1. Decide which endpoints the job calls, because each has its own IAM permission:

| Endpoint | Permission |
| --- | --- |
| `/usage` | `usageAnalytics.list` |
| `/cost` | `costAnalytics.list` |

2. Send requests through the organization-level base URL.
3. Authenticate with Google Cloud credentials.

A Google Cloud job that charts token counts alone needs only `usageAnalytics.list`. One that shows tokens next to spend needs both permissions.